**Q: Am I right that the Glean plugin for Claude runs locally and bundles several components rather than a single search command?**

Yes, on both counts. The Glean plugin for Claude runs on your computer, and it comes with fourteen components of three kinds. Six are skills: `catch-up`, `code-owners`, `codebase-context`, `find-examples`, `find-expert` and `glean_run`. Another six are agents, each assigned a job such as reading documents, analyzing meetings or finding people. The last two are hooks, which run at fixed moments: `PreToolUse` before a tool call and `SessionStart` when a session starts.